Halfway through building an internal admin command, a Python developer at an event-planning platform wants to type in a client's ID and see where that client stands with Anthropic. The client, a conference organizer, applied through an enrollment link for zero data retention (ZDR) on Covered Models.

The Anthropic Python SDK exposes this on the user profile, the Claude API record that represents one end customer. Create a client, retrieve the profile by ID, and inspect `programs`:

```python
client = anthropic.Anthropic()

profile = client.user_profiles.retrieve(profile_id)

print(profile.programs)
```

Here `profile_id` is the ID of the organizer's user profile. The `programs` value holds the program statuses, including the data retention exemption, which reads `active` for an approved end customer. The command must use `retrieve`, since the list call doesn't return the status, and it shouldn't send a beta whose name starts with `user-profiles-`, since some omit it.